**Briefing: the Amplitude plugin in the Claude marketplace**

The Claude plugin marketplace on claude.com lists a plugin named Amplitude, at https://claude.com/marketplace/plugins/amplitude. Its stated purpose is to let a person work with Amplitude, the analytics product it is named after, the way an expert analyst would. The listing's short description opens with the words "Use Amplitude like an expert", and its longer description begins "Use Amplitude as an expert analyst".

Six areas of work make up the plugin's described scope:

1. Instrumenting analytics, which means setting up Amplitude so that it collects data about a product.
2. Discovering product opportunities.
3. Analyzing charts.
4. Creating dashboards.
5. Managing experiments.
6. Understanding users and accounts.

The two descriptions on the listing name these six areas in the same order. They differ in the first item: the short one says "instrument analytics" and the longer one says "instrument Amplitude". Both end with "understand users and accounts", so the scope covers accounts as well as individual users.

The verbs in the list separate the kinds of work involved. Charts are analyzed, dashboards are created and experiments are managed, while product opportunities are something to be discovered.

Beside the descriptions, the Amplitude listing carries a "View source" link for the plugin and an install count, which showed 2,318 installs when the page was recorded.